# Code review: a test-fixing agent in the Python Claude Agent SDK

The pull request adds these options for an agent built on the Claude Agent SDK in Python:

```python
from claude_agent_sdk import ClaudeAgentOptions

options = ClaudeAgentOptions(
    allowed_tools=["Read", "Edit", "Bash", "Glob", "Grep"],
    setting_sources=["project"],
    max_turns=30,
    effort="high",
)
```

**Comment on `setting_sources=["project"]`: keep this.** It loads CLAUDE.md, skills, and filesystem hooks from the current directory. With those loaded, the agent follows the project's conventions automatically, and we avoid pasting them into every prompt. Make sure the script runs from the directory that holds them.

**Comment on `allowed_tools`: think about what this grants.** Tools listed here are auto-approved and run with no prompting, which is what makes the agent autonomous. The list includes `Bash` and `Edit`. The ticket asks for tighter control over what this agent can do, and the SDK's feature for locking down tool access is permissions. Please configure them before merging.

**Comment on the missing hooks.** A hook is a callback that fires at a specific point in the agent loop. Alongside permissions, hooks give us a place to audit, block, or transform tool calls before they execute. `PreToolUse` fires before a tool runs and is commonly used to validate inputs and block dangerous commands. When it rejects a call, the tool does not execute and Claude receives the rejection message instead. Hooks run in our application process, outside the agent's context window, so adding one consumes no context.

**Verdict:** changes requested. Project loading is right, and permissions plus a `PreToolUse` hook are still needed.